A history teacher wants his below-level group to have a note-taking frame around a primary source on two of four tasks. His instinct is to add a small heading that marks which tasks come with extra help.

Anthropic's `k12-lesson-differentiation` skill, from the `anthropics/k12-teacher-skills` repository, rules that heading out. The skill adapts a lesson into below, at and above proficiency-level versions. On below-tier documents, its output contract forbids any header, label or aside that distinguishes scaffolded tasks (those with a built-in support) from unscaffolded ones. This belongs to its "asset framing" rule, under which student-facing language must not signal reduced expectations.

What the contract requires instead is stated directly: "The organizer, annotation frame, or sentence support simply appears as part of the task layout." For the history worksheet, the annotation frame prints with the two tasks that use it, and nothing marks those tasks as different from the others.